**pr-review-toolkit license?**

MIT. The PR Review Toolkit plugin is released under the MIT license, as stated in its own README. The plugin lives at `plugins/pr-review-toolkit` in Anthropic's `claude-plugins-official` repository on GitHub, whose `/plugins` folder holds internal plugins developed and maintained by Anthropic. It is a collection of six agents for pull request review, covering code comments, test coverage, error handling, type design, code quality and code simplification.